**Claude Code has skills, CLAUDE.md, subagents, hooks, MCP servers... I never know which one to reach for. Does any official training compare them?**

The Claude Academy course "Introduction to agent skills" addresses that decision. By the end of it, you should be able to take a given use case and choose among those five options: skills, CLAUDE.md, subagents, hooks, and MCP servers. The course is centered on skills, which are guidance you write once in a SKILL.md file and that Claude Code reads automatically when a request matches, but picking the right mechanism for the job is one of its stated learning goals. It runs about 1 hour across 6 lessons.